# Timeline: where the schema and the response go in a Java structured outputs call

Tracing one Claude structured outputs request through the Claude Java SDK shows which component holds which data at each moment.

**Before sending.** The SDK generates a JSON schema from your class, aligned with the subset of JSON Schema that structured outputs support. `outputConfig(Class<T>)` then validates that schema. Nothing has left your process, since local validation sends no request.

**On arrival.** The API runs its own remote validation of the schema.

**At Anthropic's side, under zero data retention (ZDR).** The feature's ZDR eligibility is qualified, with restrictions for Covered Models. Your prompts and Claude's outputs are not stored. One item is cached, the JSON schema, for up to 24 hours counted from its last use. Tools marked `strict: true` (strict tool use) share the grammar pipeline and receive identical treatment.

**While streaming.** The reply comes in stream events, and deserialization must wait for the full response. `MessageAccumulator` collects the JSON strings. Afterward, `MessageAccumulator.message(Class<T>)` turns the accumulated `Message` into a `StructuredMessage`, which produces an instance of your Java class from the JSON.

**If conversion fails.** The error raised while converting JSON to a class instance embeds the JSON response in its message as a diagnostic aid. Logging that message records Claude's output in your own logs. Where the response might contain sensitive information, skip direct logging or redact those details from the error message first.